`$block->type === 'text'` is the guard for reading Claude's response text in the Anthropic PHP SDK. A message's `content` array can hold tool use and thinking blocks as well as text, and the check limits `->text` access to text blocks. The loop below prints every text block. A `break;` placed after the `echo` restricts the output to the first one.

```php
foreach ($message->content as $block) {
    if ($block->type === 'text') {
        echo $block->text;
    }
}
```